A QA lead asks many agents to inspect test logs and instructs each one to save its observations to a summary file. After the run he searches the workspace and finds no summaries.

In a Claude Code dynamic workflow, where a Claude-written JavaScript script coordinates subagents, findings travel a different way. Each agent hands back what it finds as its return value, and that is how results reach the script's variables. In the Claude Cookbook's runs with the Python Agent SDK, an agent that tried to write a report-style file such as `SUMMARY.md` was told to return the content instead.

He should drop the summary-file instruction and take the findings from the last `ResultMessage` of the `query()` stream. Real work products, such as converted documents, code and data files, still write to disk normally. The feature needs Claude Code v2.1.154 or later (bundled compatibly from Python SDK 0.2.90).